**Skipping parent-folder instructions on just one machine in Claude Code**

A monorepo developer may want Claude Code to ignore the top-level CLAUDE.md and another team's rules directory while keeping that choice local to their own machine. The file for a local exclusion is `.claude/settings.local.json`, and the setting to add there is `claudeMdExcludes`:

```json
{
  "claudeMdExcludes": [
    "**/monorepo/CLAUDE.md",
    "/home/user/monorepo/other-team/.claude/rules/**"
  ]
}
```

One entry begins with a wildcard and the other spells out an absolute directory path. A managed CLAUDE.md deployed by the organization stays outside the reach of this list.